**Q: What roles exist for a workspace in the Claude API? I need the exact strings.**

The Claude platform Workspaces API defines them in the `WorkspaceRole` type, which has five values:

- `"workspace_admin"`
- `"workspace_billing"`
- `"workspace_developer"`
- `"workspace_restricted_developer"`
- `"workspace_user"`

Every value starts with the prefix `workspace_`. Two of the five are developer roles, `"workspace_developer"` and `"workspace_restricted_developer"`, and they are separate values. The Workspaces API also has a second, shorter role type called `NoBillingWorkspaceRole`, which holds four of these values and leaves out `"workspace_billing"`.